Three setup actions share one place in the Google Cloud console: turning on the two services a calling project needs, clicking **Activate** to begin creating the Anthropic organization, and later clicking **Open Claude Console**. An administrator coming back days after subscribing doesn't need the Marketplace listing to find it. Opening https://console.cloud.google.com/agent-platform/claude-platform, picking the project and selecting **Anthropic managed** brings up the Claude page for Claude Models on Google Cloud (Anthropic managed).